The design-elevation folder, from a Claude Academy example of building a design Skill, is put to use by adding the entire folder to the user's skills directory. The folder holds the main SKILL.md and five reference files. On the next request for any visual output, Claude automatically consults those files, and the user receives elevated results without specifying design requirements each time. Skills work only with code execution and file creation turned on in Settings > Capabilities > Skills.